A grant writer pastes a request into Claude.ai, copies the first draft into her own editor and fixes the weak parts by hand. She rarely sends a second message on the same task.

The habit she is skipping is what Anthropic's AI Fluency Index report (February 2026) calls iteration and refinement: building on previous exchanges to refine the work, rather than accepting the first response and moving to a new task. In that study of Claude.ai conversations, it was the single strongest correlate of all other fluency behaviors. The link is a correlation, and the study did not establish a cause.

The report advises treating Claude's initial response as only a starting point. For the grant writer, that means staying in the conversation: asking follow-up questions about the draft, pushing back on paragraphs that don't feel right, and refining what she is looking for.